Scanning an entire repository, with no scope applied, is one of the jobs the GitHub Action of the Claude Security plugin for Claude Code can do. The ci-review skill uses the scan-codebase recipe for it and lets that recipe's size gauge determine `focus`. The completion mark is written only after the redactor is done and a report exists. A short summary follows, covering what was scanned, the number of findings and the stamped verification status. This path is taken when `.git/claude-security-probe.json` sets `branch_scan` to `true`.